**Sandbox identity in Linked billing**

A sandbox's own identity, such as its pod identity, is what determines which customer that sandbox serves. This rule applies when an agent runs in a sandbox with a Linked billing customer's OAuth access token, a credential that can bill only that customer (Claude Platform OAuth is in beta). A value that the sandbox sends must never make the decision. Once the identity establishes the customer, send the sandbox that customer's access token and no other customer's token.